When an MCP tool is unexpectedly blocked in Claude Desktop on 3P and the app shows a configuration error, an unrecognized policy value can be the cause. Writing `"ask-session"`, for example, blocks the tool, and the fix is to replace it with `"ask"`. The rule behind this belongs to `toolPolicy`, where administrators set tool permissions for a managed server: any value that isn't `"allow"`, `"ask"`, or `"blocked"` is read as `"blocked"` for that tool.